**What goes under `egress.gateway` for an install that dates back to 0.14?**

*Self-hosted Claude Managed Agents on Kubernetes, first installed at 0.14.0, three sandbox values files. Two use `egress.mode: gateway`. What do I add, and where?*

Add values to both files that set `egress.mode: gateway`. On installs first made at 0.15.0 or earlier, each such sandbox values file must name the server's two Services, or `helm upgrade` fails.

The names depend on `earlierNames` in your server values file, the setting that keeps the older `cma-onprem` object names. When it is `true`:

```yaml
egress:
  gateway:
    serverService: cma-onprem
    serverEgressService: cma-onprem-egress
```

When it is `false`:

```yaml
egress:
  gateway:
    serverService: cma-server
    serverEgressService: cma-server-egress
```

This requirement is tied to gateway mode, so it doesn't cover your third file.